How many cases in a Claude API eval repeat each other exactly or nearly? Are labels or categories balanced? How are prompt lengths and expected-answer lengths distributed? Which rows fail the schema, lack fields or are plainly malformed? A short script that loads every case answers all of these at low cost, exposing skew, duplicates, truncation and broken rows in a set of any size. That script is Tier 1 of the three-tier case-set audit.